To set External Storage or human review for a workspace in a Claude Console organization, send an Admin API request to `POST /v1/organizations/workspaces` or `POST /v1/organizations/workspaces/{workspace_id}` that includes `inference_data_privacy`. Since this affects the location or protection of the organization's data, it is classed as a sensitive action, and the credential meant for it is a short-lived access token scoped `org:admin`.